The `playground` skill from Anthropic's claude-plugins-official repository is meant for requests in which a user asks for an interactive playground, an explorer, or a visual tool for a topic. A playground here is a single HTML file with controls, a live preview and a copyable prompt. The skill applies especially "when the input space is large, visual, or structural and hard to express as plain text."